**The server starts, but it has no key**

Rohan's agent launches a tool server from a command. The server needs an API key to reach the outside service it wraps, and Rohan can't see where the key belongs.

Most MCP (Model Context Protocol) servers require authentication to access external services. In the Claude Agent SDK, API keys, tokens and other credentials reach the server through the `env` field of its configuration, next to `command` and `args`. In Python, with `<MCP_SERVER_PACKAGE>` standing for the server's package name:

```python
import os
from claude_agent_sdk import ClaudeAgentOptions

options = ClaudeAgentOptions(
    mcp_servers={
        "api-server": {
            "command": "npx",
            "args": ["-y", "<MCP_SERVER_PACKAGE>"],
            "env": {"API_KEY": os.environ["API_KEY"]},
        }
    },
    allowed_tools=["mcp__api-server__*"],
)
```

The TypeScript equivalent is `env: { API_KEY: process.env.API_KEY }`. For servers reached over HTTP or SSE, Rohan would pass authentication in `headers`.